**How the Binder Gauntlet back-tests fit the `binder-gauntlet` skill**

Binder Gauntlet, in Anthropic's anthropics/life-sciences GitHub repository, is a guide to designing and checking de novo miniprotein binders. The guide ships the `binder-gauntlet` skill, and it tells Claude to run that skill's cheap checks at every selection round of a design session, not only at the end. A companion page, `binder-gauntlet/backtests.md`, holds two computed studies on public reference proteins, and each one corresponds to a named part of the skill.

The first study passed known binders and non-binders through the same structure-prediction screen, using the public PD-L1 sample target. It is the skill's Part A3, "controls through the identical protocol", carried out at a larger scale than a design session would afford. The match has one gap: A3 includes a decoy *target* of PD-L1's fold class, and the back-tests page does not cover that item.

The second study is a public panel of small proteins with computed descriptor ranges. It supplies the reference half of the skill's Part B, "developability profile". The skill reports a design's own numbers against those references, which is what its Principle 4 asks for.

Part B is covered only in part. The reference panel includes B1 (liabilities, with their exposure and interface membership), B2 (charge) and B3 (hydrophobic surface by face). It also includes the heuristic half of B4 and the A280 and host notes of B8, where A280 means absorbance at 280 nm. Items B5–B7 and B9 are absent, because they need tools that the back-tests page does not assume.